`MessageNewParams` can be stored as JSON and restored later in the Anthropic Go SDK with a fixed sequence: marshal, declare an empty value, unmarshal, attach. The last step, `param.SetJSON`, needs SDK v1.20.0 or later. Once it has run, marshaling `params` yields the stored JSON and no longer reflects the struct's fields.

```go
b, err := json.Marshal(original)
if err != nil {
	panic(err)
}

var params anthropic.MessageNewParams
if err := params.UnmarshalJSON(b); err != nil {
	panic(err)
}
param.SetJSON(b, &params)

b2, _ := json.Marshal(params)
fmt.Println(string(b) == string(b2)) // true
```